**Enabling tool search without other Claude Code betas on a gateway**

An administrator of a Claude Desktop gateway deployment could, as of 2026-08-27, switch on tool search while every other experimental Claude Code beta remained suppressed. The narrower behavior was one of the third-party (3P) changes in release v1.40609.0, and it applied specifically to gateway deployments. The configuration key whose scope was changed this way was `toolSearchEnabled`.